When Claude has written code and a user needs to run it both quickly and securely, Vercel's listing on the Claude Marketplace points to one specific primitive, meaning one of the Vercel building blocks that plug in to Claude. That primitive is Vercel Sandbox, which the listing credits with giving users confidence to execute Claude-generated code.